**Q: My understanding is that launch-your-agent keeps v0 bare, so things like MCP connectors or a memory store get cut. Correct?**

No. The interview guide of the launch-your-agent skill for Claude Code scopes a Claude Managed Agents build into versions and does not gatekeep by primitive. An MCP connector, vault, memory store, custom tool, document or custom skill, schedule, or even multiagent belongs in v0 when two conditions hold: the core job doesn't work without it, and it can be wired now, for instance because the credential is on hand.

Whatever the job wants but doesn't need on the first pass is written into NEXT-DIRECTIONS as a numbered sequence of planned increments (v1, v2, …), each with its mechanism. "Not in v0" therefore reads as "scheduled for v1", never "cut".